How do you learn whether Claude accepted your AWS KMS key? On Claude Enterprise, wait after clicking **Add**, for as long as 30 seconds. You'll see either **The encryption key couldn't be added.** or **Encryption key configured.**, and the latter is followed by clicking **Done**. On Claude Platform, a pass shows as **Connected** and a failure as **Connection failed**, but you start that customer-managed encryption key (CMEK) check yourself with the **Verify** button next to the key.